The catalog-listings skill belongs to the merchant agent in Anthropic's GitHub repository anthropics/commerce-agents, where its file is `merchant-agent/skills/catalog-listings/SKILL.md`. The merchant agent is the Claude-based agent that a business's staff use to run the back office. This skill covers creating and improving listing content: titles, descriptions, attribute completeness, categorization fixes, image callouts written as text, edits from material the operator (the staff member using the agent) supplies, and content-quality audits and bulk fixes across many listings. Its description says it is not needed for questions about how a listing is performing.